**Scheduled tasks for a recurring competitive teardown**

A scheduled task in Claude Cowork makes a competitive teardown repeat. Create one by asking Claude, or by opening Scheduled in the sidebar. For example:

```
Set up a scheduled task for every Monday at 9am: if a new quarter folder exists under Product/competitive, run /competitive-brief, write the matrix and gap brief there, and post a one-line summary of new exposed cells.
```

The customized `/competitive-brief` skill, from the Product Management plugin, then re-browses the competitor set and rewrites the matrix.